Claude Sonnet 5.6 and the legacy Claude Sonnet 4.6 share a 1M-token context window and a 128K max output on the synchronous Messages API. They differ elsewhere:

| | Claude Sonnet 4.6 | Claude Sonnet 5.6 |
| :---- | :---- | :---- |
| Input / output price per million tokens | $3 / $15 | $2 / $10 |
| Reliable knowledge cutoff | Aug 2025 | Oct 2026 |
| Thinking | Adaptive (extended deprecated) | Adaptive (always on) |
| Default effort on the Claude API | `high` | `medium` |